# How to make a Claude agent loop stop cleanly

A long-running agent on the Claude API can finish in three ways: Claude gives a final answer, the turn budget runs out, or the input becomes too large. These steps follow the Python SDK loop in the Claude Cookbook context engineering notebook.

**1. Build the request.** Add optional settings only when they are present. Context management settings travel in the `context_management` parameter, and beta features travel in `betas`.

```python
if context_management:
    kwargs["context_management"] = context_management
if betas:
    kwargs["betas"] = betas
```

**2. Wrap the call.** Requests with betas use the beta client method. The notebook interprets `anthropic.BadRequestError` as an exceeded context window or a similar input-too-large error, so it raises a flag and leaves the loop without crashing.

```python
try:
    if betas:
        response = client.beta.messages.create(**kwargs)
    else:
        response = client.messages.create(**kwargs)
except anthropic.BadRequestError as e:
    hit_limit = True
    break
```

**3. Record how full the context is.** Add `usage.input_tokens`, `usage.cache_read_input_tokens` and `usage.cache_creation_input_tokens`, and substitute 0 for any missing value. The first field omits cached tokens, and on its own it makes cache hits look like reductions in context.

**4. Decide whether to continue.** Append the assistant message. If it contains no `tool_use` blocks, treat it as the final answer and break. Otherwise, run each tool and append one `user` message whose content lists a `{"type": "tool_result", "tool_use_id": call["id"], "content": result}` block for every call.

**5. Cap the turns.** Iterating with `for turn in range(1, max_turns + 1)` ends the session at `max_turns` even when tool calls keep arriving.

Return `hit_limit` with the results so that callers can distinguish a rejected request from the other two endings.